# Design note: an organization administration tool on the Anthropic Go SDK

This note records which administrative features an internal Go tool can rely on when it targets anthropic-sdk-go 2.27.0 (2026-12-22).

**API key inventory.** Version 2.22.0 (2026-12-14) made it possible to list Admin API keys, to read and update them, and to filter the API key list by type and principal. It also added the `key_type` field. That release included deleting Admin API keys too, but 2.26.0 (2026-12-21) removed the delete endpoint. The tool therefore offers list, read and update for Admin API keys and has no delete action.

**Workspace settings.** Version 2.25.0 (2026-12-18) added `none` as a value of the Workspace setting `safeguards_storage`, for zero data retention. The settings screen must recognize that value.

**Claude Tag Bundles.** Support grew across releases. Read-only repositories were added to Bundles in 2.22.0. Creating and renaming Bundles, and support for their credentials and domains, came in 2.27.0, which sets the tool's minimum version.

**Usage and cost reports.** The product filter gained Claude Meetings in 2.22.0 and Claude Science in 2.25.0, so both belong in the filter menu. Chat and session tags joined these reports in 2.22.0.

**Analytics.** Two additions from 2.25.0 become columns: connector file upload and download counts in user analytics, and each user's tagged request count in the analytics users report.